What an organization must do about Claude Opus 5.6's 30-day data retention requirement depends on which of three arrangements it has. Standard data retention calls for no change. An organization with Enterprise Frontier Safeguards ZDR (zero data retention) can use the model under that arrangement. All other ZDR arrangements need an eligibility check ahead of moving traffic, since some organizations are excluded and some must first get approval or accept terms. That third group is called Legacy ZDR.